**Q: Timing question about RAG: is the outside data loaded once at startup, or does something happen on each query?**

In retrieval augmented generation (RAG), the data is retrieved at runtime, when a query is sent to the model. The order matters. First, information relevant to the input prompt must be retrieved from the knowledge base. Then that information is passed to the model together with the original query, and the model uses it to guide the output it generates. Take a recipe assistant built on the Claude API: a user asks about substituting buttermilk, the matching entries are pulled from the recipe collection, and those entries go into Claude's context window alongside the user's question.